**Q: Ten of my tools relate to invoices. If Claude searches for "invoice", do all ten load?**

Not by default. One search with the tool search tool in the Claude API returns up to 5 matching tools, delivered as `tool_reference` blocks that the API then expands into full definitions. So a default search would bring in at most half of your ten invoice tools. Five is a default and can be overridden: on the Claude 4.5 and later models that support tool search, Claude can set a `limit` in its search input to change how many matches come back. Note where that value lives. It is part of the input that Claude writes when it performs the search.